**Fewer exchange events than requests**

A Claude Code session may send more requests with cloud credentials than the Compliance API feed shows exchanges for. The reason is the agent proxy's exchanged-credential cache: a request answered from it reuses credentials already obtained, so nothing is exchanged or logged as an exchange. To follow the traffic request by request, read the agent proxy network events. To see the actual exchange calls, one event for each, read the `ccr_agent_proxy_anthropic_oidc_token_exchanged` activities returned by `GET /v1/compliance/activities`.